# Which generation controls still reach Claude from an OpenAI client

Chat Completions offers many fields that shape output: its length, where it stops, and how it is sampled. Anthropic's OpenAI SDK compatibility layer, which lets an official OpenAI SDK call the Claude API for evaluation, treats these groups differently.

## Length and delivery

This group transfers intact. Either `max_tokens` or `max_completion_tokens` can cap the output, and `stream` and `stream_options` are fully supported. Any `stop` sequence works provided that it is not whitespace. The `model` field has to name a Claude model, such as `claude-sonnet-4-6`.

## Sampling

`temperature` is accepted from 0 to 1 inclusive, and a larger number is capped, so 1.5 is treated as 1. `top_p` is handed on to the model. The two cannot share a request: setting both returns a 400 error.

Newer models are stricter. Claude 4.7 and later models and Claude Mythos Preview answer with a 400 error when `temperature` is under 1, or when `top_p` differs from its default, `0.99`. Leave both fields out for those models. Depending on the model, text generated with a non-default value of either field might also lack the text watermark.

## Fields with no effect

Repetition and token-level controls are ignored: `presence_penalty`, `frequency_penalty` and `logit_bias`. So are `seed`, `logprobs` and `top_logprobs`. The layer likewise disregards `metadata`, `user`, `store`, `service_tier`, `prediction`, `audio` and `modalities`.

| Setting | Claude Sonnet 4.6 | Claude Opus 4.7 |
| --- | --- | --- |
| `temperature` of 0.4 alone | Accepted | 400 error |
| `temperature` and `top_p` together | 400 error | 400 error |
| `frequency_penalty` | Ignored | Ignored |